Mei works on contract for a furniture retailer and has linked none of its tools to Claude. She has a diff in her clipboard and wonders whether a review is possible with that alone.

It is, with the code-review skill in Anthropic's Engineering plugin (repository anthropics/knowledge-work-plugins). The skill has a standalone mode that always works, without connectors to outside tools. It takes a pasted diff, a pull request URL or a pointer to files.

In that mode the skill performs four kinds of check:

- a security audit (OWASP top 10, injection, auth)
- a performance review (N+1, memory leaks, complexity)
- correctness checks (edge cases, error handling, race conditions)
- style checks (naming, structure, readability)

It gives actionable suggestions with code examples. Mei pastes her diff and asks for the review. Connecting source control, a project tracker or a knowledge base would add further steps.